**One messy tab versus an organized workbook**

Jonas, a junior accountant practicing consulting cases at night, keeps everything on a single tab, with assumptions typed directly into formulas. Testing a different strategy means rebuilding half of it.

He can upload the case to Claude and ask it to extract the data into a spreadsheet model with formulas and frameworks. In Claude Academy's case practice example, the Excel model that Claude builds has five parts:

- A data extraction sheet with key metrics (revenue, costs, market data, customer segments) organized and labeled
- Calculation sheets for profitability by business line, margins, and growth projections
- Framework templates for break-even analysis, market sizing, and competitive positioning
- Scenario analysis with adjustable assumption cells
- A dashboard summary of key findings and metrics

The adjustable assumption cells answer Jonas's problem, since they exist for testing different strategies.